Kenji works in operations at a logistics firm and is building a dashboard that shows how the company's Zoom account is configured. The dashboard only displays values and never changes them, so he is looking for a view-only permission.

Among Zoom's classic OAuth scopes, the named permissions an app requests, `account:read:admin` fits. Its description is "View account info". The classic scopes reference in the Zoom plugin, from Anthropic's knowledge-work-plugins repository, associates it with seven APIs, all of them "Get" calls: "Get account settings", "Get locked settings", "Get indicators settings", "Get indicators settings [Deprecated]", "Get an account's webinar registration settings", "Get account's managed domains" and "Get account's trusted domains". Kenji should note that the indicators API appears twice, once as a version marked deprecated. No update or delete API is listed under this scope.